A boat-building workshop is adding a backup script that saves copies of its uploaded hull drawings and its custom skills. The developer assumes that look-but-don't-touch permissions show only names and that fetching the actual bytes needs something broader. On Claude Platform on AWS, read-only access already includes downloads. The `GetFile` IAM action authorizes file metadata at `GET /v1/files/{id}` and the content at `GET /v1/files/{id}/content`. The `GetSkill` action authorizes skill and version metadata plus the content route `GET /v1/skills/{id}/versions/{version}/content`.

On the IAM side, those two actions cover the script's downloads, with `ListFiles` and `ListSkills` added for discovery. The reverse also holds: any principal given read-only access can download file bytes and skill bytes, not just list them.